`shared/quickbooks-report-traps.md` is an example of a vendor-specific technical note that the connector-neutrality rule in Anthropic's small-business plugin permits. It documents real behaviour of one connector, which the rule calls a gotcha rather than a preference. Such notes are to be kept and labelled as connector-specific, with sibling files added for other connectors as their traps are found. Worked examples may also name a vendor, provided they show the owner's tool in use; advice like "let's connect QuickBooks first" is not allowed.